The education small-group Android client closes the list of five high-level scenarios in the video-sdk skill of the Zoom plugin, a partner-built Claude plugin in Anthropic's knowledge-work-plugins GitHub repository. This Zoom Video SDK app uses dynamic layouts for the active speaker and for breakout-like flows. It also surfaces two things in its user interface (UI): the local recording policy and the consent state.